**Q: `/claude-api latency-optimize` finished and told me "no changes recommended". Did it fail?**

It reported a finding. In Claude API latency optimization, "no changes recommended" is a valid result, and this claude-api skill workflow says so when that is what it found. A change is called a win only when the project's eval shows quality held and a measurement shows the wait fell on your workload.

You may also see "can't tell". That verdict is given when the difference between the current setup and the change is inside the measurement noise, so the timings can't show whether the change helped. Both outcomes are results in their own right, and stating them is one of the workflow's six fixed ground rules.